**Keep your own copy until the response starts**

An agent on a Claude message thread (beta) should retain the messages it is sending, tool results included, until a response has begun. If the attempt ends earlier, for instance with an API error, those messages are no longer part of the pending conversation and have to be supplied once more. The reason is the SDK thread helper's rule for such failures: messages given to a call that fails before a response starts are dropped.